An AI governance counsel at an airline has a list of mismatches between the company's AI policy and its approved tools. He has time to fix only the ones that cannot be left as they are, and he needs a test for picking them out.

The policy-monitor skill in the ai-governance-legal plugin (GitHub repository anthropics/claude-for-legal) supplies one. It classifies a gap as a REQUIRED update in either of two cases. In the first, the AI policy makes a commitment that a saved output, such as an AI Impact Assessment, triage result or vendor AI review, contradicts. In the second, an approved use case has no policy coverage and affects external parties. The skill's reason is that not updating creates a material misrepresentation.

The other class, ADVISABLE, applies when the policy is silent but not in conflict. All findings are drafts for attorney review.